`customer-inquiry-intake`, the RFQ (request for quote) intake skill of the Claude for Manufacturing plugin, covers the customer who never answers the plant's questions. After the configured interval, it tells Claude to surface the inquiry as stale, with the provisional bid/no-bid recommendation and the open questions attached. The inquiry remains open, because in the skill's words "a timeout is never a decline." The skill also forbids letting the inquiry go quiet, since that is how the plant's unbid book, the RFQs that age out without a bid, grows.